Data exfiltration becomes a risk when three things meet: input that cannot be trusted, sensitive data that Claude is processing, and a tool that can request URLs. A developer facing that combination on Claude Platform can consider removing the third element by disabling the tool altogether. The tool in question is web fetch, which should be used only in trusted environments or when the data being handled is non-sensitive.